**Q: We built a sentiment classifier and my manager wants success criteria firmer than "it looks right." What did Anthropic's guidance suggest measuring, and where do the target numbers come from?**

The Claude documentation used in the Claude Cookbook guide "Retrieval augmented generation" (July 2, 2024) said to evaluate a sentiment analysis model with quantitative metrics, such as F1 score. It also said to set specific targets for those metrics, drawn from industry benchmarks and prior experiments. In the guide's recorded evaluation, an answer from Claude 3 Haiku additionally listed response time and percentage of non-toxic outputs. Those two metrics were not in the reference answer, but the judge, Claude 3.5 Sonnet, found them consistent with it and marked the answer correct.